To learn which subagents run together, the audit in Anthropic's single-agent-loop-kit has two routes. If no traces exist, Claude reads the code for cases where one agent requires another's output as input, and labels the inventory's traffic columns as inferred. If an export exists with a line per subagent call (trace id, timestamp, agent name), a script computes volume, time share, back-to-back pairs and the most common sequences. It should be given `--exclude <name>` only when the router shows up as an agent in that file. The script is `coupling_map.py`:

```bash
python3 <skill folder>/scripts/coupling_map.py traces.jsonl
```